**Auto-pause** allows risk detection, which reviews agents in self-hosted Claude Managed Agents, to pause agents automatically. To enable it, go to the **Risk detection** page, click **More actions**, turn on **Auto-pause**, and confirm. Know the effects of a pause first. It stops every running session of the agent, blocks new sessions, and ends the sandboxes of all the agent's sessions. Resuming the agent doesn't restore those sandboxes.